**Tickets wait about half an hour in our queue before anyone is assigned. We're evaluating Claude for routing. What's a good target for that wait?**

The metric is time-to-assignment, which tracks how quickly a ticket is assigned after the customer submits it. Best-in-class systems often average under 5 minutes, well below your half hour. Many aim for near-instantaneous routing, and that is possible with LLM implementations.

Faster assignment generally leads to quicker resolutions and better customer satisfaction. The metric can be useful whether or not an LLM does the routing, so you can record it for your current process and again for the Claude-based one.